**Handing values to a server's prompt**

To give a value such as `456`, or a pair of values such as `login-bug` and `high`, to a prompt from an MCP server, type the values on the same line as the command in Claude Code. Spaces separate the command from the first value and each value from the next. These trailing values are the MCP prompt's arguments:

```text
/mcp__jira__create_issue login-bug high
```

```text
/mcp__github__pr_review 456
```